**Quick check before I plan next quarter: is moving off Claude Haiku 3.5 optional, or do we actually have to do it?**

You have to. Claude Haiku 3.5 is retired, and so is Claude Haiku 3. The retirement covers three platforms: the Claude API, Amazon Bedrock, and Claude Models on Google Cloud (Google managed). Switching from one of those platforms to another won't bring either model back.

The Haiku model to move to is Claude Haiku 5.5, whose Claude API model ID is `claude-haiku-5-5`. Budget for more than a string swap. You'll make all the changes that a Claude Haiku 4.5 migration needs, plus several that apply only to the older Haiku models, such as tool version upgrades and a prompt review.